**How small or large can the thinking budget be for Claude Opus 4.6 when I go through the OpenAI SDK? I wanted something like 500 tokens.**

500 is too low. On models other than Claude 5 and later and Claude Mythos Preview, Claude's OpenAI SDK compatibility layer expects `thinking` in the form `{"type": "enabled", "budget_tokens": N}`, and `N` has two bounds. The floor is 1,024. The ceiling is your output limit: `N` must be less than `max_tokens` or `max_completion_tokens`, whichever one the request sets. With `max_tokens` at 4000, for example, a budget of 2000 is valid, while 4000 is not, because the budget has to be strictly lower. Claude 5 and later models and Claude Mythos Preview need none of this: leave `thinking` out, since it's on by default.